**My understanding is that the Notion connector for Claude has dedicated tools for skills, including one that turns a page into a skill. Have I got that right?**

You have. The Notion connector in the Claude marketplace lists five tools for skills, and `notion-convert-page-to-skill` is one of them. The other four come in two pairs: `notion-get-enabled-skills` and `notion-update-enabled-skills`, then `notion-upload-skill` and `notion-download-skill`. Skills also appear among the connector's key features. According to its listing, storing memories and skills in Notion lets your agents follow your preferences and ways of working, a feature that it calls "Share one brain across agents."